**`seen`, filled with earlier idles before a message**

`seen` is the set of event IDs that the Python reference client for Claude Managed Agents async tools treats as already handled. Before sending a new `user.message`, the client adds the ID of every existing `session.status_idle` event to it. The loop later reads the session's history, skips those IDs, and an earlier turn's idle can't end the new turn.

```python
message = {"type": "user.message", "content": [{"type": "text", "text": text}]}
for event in client.beta.sessions.events.list(session.id, types=["session.status_idle"]):
    seen.add(event.id)
client.beta.sessions.events.send(session.id, events=[message])
```